A finance business partner prepares a quarterly review entirely in Microsoft Office. The model is a spreadsheet, the narrative is a text document, the presentation is a slide deck, and the follow-ups go out by email. She dislikes leaving the open file to ask Claude something elsewhere and then carrying the answer back.

Claude for Microsoft 365 is the product for her case. It extends Claude Cowork, in which Claude reads, edits, and produces real outputs, to Office documents. There is a Claude add-in for each of four applications: Word, Excel, PowerPoint, and Outlook. She can use the Excel add-in while in the model, the Word add-in for the narrative, the PowerPoint add-in for the deck, and the Outlook add-in for the follow-up messages, working with Claude inside each application.